**Our Claude Enterprise org can set the default model in the admin settings or in Claude Code's managed settings. Should we do both to be safe?**

Set it in one place. For consistent behavior across all Claude Code surfaces, Anthropic recommends setting the default model only in Organization settings > Models.

Doing both can produce mismatches. When `model` is set in managed settings, the Claude Code CLI and IDE start on that model and ignore the default from Organization settings > Models. A `managed-settings.json` file also applies only to sessions that run on the device that has it, so other sessions may start on a different model. If you rely on the organization default, members need Claude Code CLI version 2.1.199 or later, because earlier versions won't pick it up.